A penalty of 56% to 58% over the 1-hour prompt cache is what Anthropic recorded on Claude Opus 5.5 when each turn came after a 45-minute wait. Shorter waits cost less extra: 9% to 10% at 20 minutes and 4% to 6% at 6 minutes. Claude Opus 5 and Claude Sonnet 5 also came out more expensive once every turn followed a pause of at least 6 minutes. The method that carried this penalty was refreshing the Claude API's 5-minute cache with `max_tokens: 1` keep-alive requests.